# Reading two `kubectl` commands used in a Claude Enterprise MCP tunnel token switch

Operators who create the connect token's Kubernetes Secret themselves on a Helm install run one command to store the new token and another to verify the result. Both assume the install name `mcp-tunnel`, and the Helm steps assume `values.yaml`, unless a step says otherwise. An install with a different name uses that name in place of `mcp-tunnel` in every step and command, linked pages included.

## Storing the token

```bash
(
  printf 'Connect token: '; read -rs TOKEN; echo
  [ -n "$TOKEN" ] && printf %s "$TOKEN" |
    kubectl -n mcp-tunnel create secret generic "tunnel-connect-$(date +%Y%m%d%H%M)" \
      --from-file=connect-token=/dev/stdin
)
```

The command prompts for the token, does nothing if the input is empty, and otherwise pipes the value into a Secret whose name ends in a timestamp. The value is stored under the key `connect-token`, and `kubectl` prints the name of the new Secret.

## Between the two commands

Note the name that `tunnel.connectTokenSecret` currently holds, set the printed name there, and apply the change. Wait until the old pods are all gone and each new pod is Ready, meaning connected to Anthropic. If the new pods don't become Ready, keep the old token, restore the noted name, and apply that change.

## Verifying what the pods read

```bash
kubectl -n mcp-tunnel get pods -l app.kubernetes.io/instance=mcp-tunnel,app.kubernetes.io/component=gateway \
  -o jsonpath='{..env[?(@.name=="TUNNEL_TOKEN")].valueFrom.secretKeyRef.name}'
```

The label selector picks the install's gateway pods. The JSONPath expression finds the `TUNNEL_TOKEN` environment variable on each pod and prints the name of the Secret behind it. Proceed only when the output contains the new Secret name and no other name.